**Bash and the Write tool's read requirement**

Bash, the Claude Code tool that executes shell commands, can also satisfy the Write tool's read-before-overwrite requirement. With some models and files, Claude must read an existing file in the current conversation before Write overwrites it. Viewing the file with Bash can count as that read, under the same rules that apply to the Edit tool.